The tres-asset-balance-validation skill, part of the TRES Finance plugin for Claude Code, matches native tokens, which have no contract, by comparing `asset.symbol` case-insensitively and requiring DeBank's `chain` to match the TRES platform of that balance row. This handles a wallet that holds ETH on both Ethereum and Arbitrum, since each TRES row finds its own per-chain DeBank entry. Symbol-only matching is the last resort. It applies when a native token balance matches no specific DeBank chain entry, for instance when TRES or DeBank uses a different chain label.